**Reusing structured output classes across PHP clients**

*We describe Claude's response format with `StructuredOutputModel` classes. I assume all the clients in the SDK share the same features, so those classes should carry straight over to Bedrock and Foundry, right?*

That assumption fails for exactly those two. `StructuredOutputModel` classes are the Anthropic PHP SDK's helpers for structured output, meaning responses that follow a shape you define. Through at least version 1.22.0 of `anthropic-ai/sdk`, they are not accepted by `MantleClient`, the Amazon Bedrock client, or by `Foundry\Client`, the Microsoft Foundry client.

On Bedrock and Foundry, supply a raw schema instead, with the shape written out as a schema and not as a PHP class. If one codebase targets the Claude API directly as well as either platform, the requests that go through `MantleClient` or `Foundry\Client` need the raw-schema form.